**Four goals for one Zoom chatbot**

Answering questions asked in natural language, triggering Zoom Meeting creation, searching and retrieving chat history, and giving intelligent assistance across Zoom products are four jobs that one Zoom Team Chat bot is intended to cover. That list of goals is the scenario of "AI-Powered Team Chat Bot with LLM Integration", a use case in the partner-built Zoom plugin found in Anthropic's knowledge-work-plugins GitHub repository, where LLM means the large language model (Claude or GPT) behind the bot.